**Code review: an `env` block in Claude Code settings**

A teammate proposed this `~/.claude/settings.json` for Claude Code:

```json
{
  "env": {
    "CLAUDE_CODE_RESTRICTED": "1",
    "CLAUDE_CODE_RESTORE_CONFIG_FROM_BACKUP": "1",
    "CLAUDE_CODE_RESUME_HINT_COMMAND": "my tool",
    "CLAUDE_CODE_SCROLL_SPEED": "25"
  }
}
```

**`CLAUDE_CODE_RESTRICTED`: wrong place.** Claude Code ignores this variable in a settings file's `env` block, so sessions would not start in restricted mode. Export it as `1` before launch, or pass `--restricted`, which is equivalent. The variable needs v2.1.248 or later.

**`CLAUDE_CODE_RESTORE_CONFIG_FROM_BACKUP`: wrong place, and it has a cost.** It is also ignored here. Set to `1` in the shell on v2.1.348 or later, it lets `claude -p` replace a damaged `~/.claude.json` with a backup and keep running. Anything changed since that backup is lost.

**`CLAUDE_CODE_RESUME_HINT_COMMAND`: wrong place and invalid value.** This one belongs in a wrapper script that starts Claude Code, since the `env` block is ignored for it too. The name must match `^\w[\w-]*$`, and `my tool` contains a space. With `mytool`, on v2.1.323 or later, a local session exits by printing `mytool --resume <session-id>` where it would have printed `claude --resume <session-id>`.

**`CLAUDE_CODE_SCROLL_SPEED`: out of range.** The mouse wheel multiplier for fullscreen rendering accepts positive values up to 20. Use `3` to match `vim` when the terminal sends one unamplified wheel event per notch, or a fraction such as `0.5` when the terminal already amplifies wheel events. The JetBrains IDE terminal is an exception: Claude Code ignores the variable there and uses its own scroll handling.

The three misplaced variables move to the wrapper script:

```bash
export CLAUDE_CODE_RESTRICTED=1
export CLAUDE_CODE_RESTORE_CONFIG_FROM_BACKUP=1
export CLAUDE_CODE_RESUME_HINT_COMMAND=mytool
claude "$@"
```